**Q: I have `disallowed_tools=["BashOutput"]` in my Python Agent SDK options and there's no error, so it's still blocking that tool, right?**

No, the entry does nothing now. `BashOutput` was an alias for `TaskOutput`, the tool that retrieved a background task's output, and Claude Code v2.1.277 removed that tool. A `disallowed_tools` entry that names `TaskOutput` or `BashOutput` is silently ignored, and a deny rule that names either one gets the same treatment. You won't see a warning, so the absence of an error tells you nothing about whether the entry applies. On v2.1.277 and later, Claude reads a background task's output file through the `Read` tool, which your old entry doesn't name.